**Planned coaching for candidates and automations for employers**

Helping job seekers understand their strengths and growth areas through personalized feedback and coaching was one goal for a wider use of Claude. A second goal was new automations that would let employers offer a brand-positive candidate experience globally. Both items appeared as future plans on the roadmap of Skillfully, the AI job simulation company, when Anthropic published its Claude Platform case study about it.